A colleague pastes a snippet into the team chat for a bedtime-story app: add one field to the request, and another model is lined up as a backup. The app's developer is about to copy it, but the app reaches Claude through Claude Models on Google Cloud (Google managed), the offering that Google operates as part of Agent Platform.

That field is the `fallbacks` parameter, which drives server-side fallback, and this offering doesn't support it. The replacement is the client-side fallback pattern, in which the fallback is handled by your own application and not by the server. Leave `fallbacks` out of requests sent through the Google managed client (`AnthropicVertex` in Python) and put the fallback in the app's code. When choosing the backup model, confirm that your region offers it, since available Claude models differ by region.